**Q: A colleague wants to approve write permissions for our claude.ai users. That's a separate product, so our Claude Desktop on 3P users stay read-only, yes?**

No. The Microsoft 365 connector in claude.ai uses the same connector app as the remote Microsoft 365 connector for Claude Desktop on 3P. In Microsoft Entra, that app is named **M365 MCP Server for Claude**. When an administrator approves the write scopes for the whole tenant, for either product, write actions become available to every remote connector user in that tenant.

Two routes have this effect: the admin consent link used during setup, and **Grant admin consent for {your organization}** on the app's **Permissions** page. Each one approves every permission the connector requests, write scopes included.